**Q: Refusal came back, no retry happened, `recommended_model` is `null`. Possible causes?**

The Claude API's server-side fallback beta (`server-side-fallback-2026-07-01`), which retries refused requests on another model, returns the previous model's refusal with `stop_details.recommended_model` set to `null` in five situations:

- A workspace rate limit of 0 blocks the fallback model.
- The refusal belongs to an excluded category.
- Default routing has no model for the refusal's category.
- A tool-use block was still open in a stream.
- A compaction summary was declined.

No later entry in `fallbacks` runs in any of them. A fallback model that is rate limited or overloaded looks different, because the field then names that model. Requests with structured outputs or strict tool use have further cases of their own where a refusal stands.